**Three ways to classify a privilege log entry**

A privilege log lists the documents over which a party claims privilege in litigation. The privilege-log-review skill, part of the litigation-legal plugin in Anthropic's claude-for-legal repository, gives such a log a first-pass review and places every entry in one of three states. Confidently privileged entries (✅) keep their designation with no flag. Uncertain entries (✅ + ⚠️) keep their designation and gain a flag for the attorney. Confidently not privileged entries (❌) receive a recommendation to remove the designation, with the assessment recorded.

The ✅ state covers four kinds of material:

- communications between client and outside counsel that seek or provide legal advice, with no third parties copied
- communications between client and in-house counsel that are clearly legal advice rather than business advice, with no third parties
- work product created in anticipation of litigation, by or for counsel
- communications within the control group about legal strategy

One limit applies to in-house communications. When the jurisdiction is non-US or the matter touches EU regulators, they have no ✅ tier and all go to attorney review with a jurisdiction note.

The ❌ state is for unambiguous cases only: no attorney involved anywhere, business advice with a lawyer merely CC'd, underlying facts (communications about facts can still be privileged), a copied third party who is clearly outside privilege, and attachments that are independently non-privileged. A close version of any of these counts as uncertain.

Everything between the two confident states falls to ✅ + ⚠️, which is the default. The skill tells Claude not to withhold a privilege designation because of its own view of a subjective test. Those calls belong to the attorney.